**Filtering `stop_reason.event_ids` on a paused session**

`stop_reason.event_ids` is the starting list when a client reconnects to a paused Claude Managed Agents (beta) session. Read it from the latest `session.status_idle` event, then drop two kinds of entries. Leave out a call whose session thread has terminated. Also leave out a call whose thread already shows an `agent.tool_result` or a `user.custom_tool_result` for it that you didn't send. With async tools, the list itself can be missing calls.